**Q: A Zoom Meeting SDK call returned 0, so my handler logs it as a failure. Zero means it didn't work, right?**

Often it means the opposite. The Zoom plugin, a partner-built plugin in Anthropic's knowledge-work-plugins repository, warns in its "Known Limitations & Quirks" reference that the enum value 0 often represents success in Zoom SDKs, not failure. Its Meeting SDK example is:

```cpp
// Example: Meeting SDK
SDKERR_SUCCESS = 0  // This is success!
SDKERR_UNKNOWN = 1  // This is an error
```

With these values, a handler that treats 0 as an error would log successful calls as failures. The reference says to always check the SDK's enum values and not to assume in error handling that 0 equals an error. Since it says "often", confirm the meaning in the enum you are using.